Liam is writing a one-page cheat sheet for a new assistant at his Amazon toy shop. He wants to list the shortcuts that can be typed into Claude for the problems that come up most often.

The Amazon Selling Partner plugin, which connects an Amazon Seller Central account to Claude and is in beta on the Claude marketplace, includes three slash commands, each a short name that begins with a slash:

```
/sp-fix-listing
/sp-sales-drop
/sp-stockout-check
```

The listing describes each one. `/sp-fix-listing` finds suppressed or inactive listings and fixes them with the seller's approval. `/sp-sales-drop` diagnoses why Amazon sales dropped and gives safe next steps. `/sp-stockout-check` checks FBA inventory for stockout risk and offers restock or price options, also with the seller's approval. All three names start with `/sp-`, which Liam notes at the top of his sheet.